**Suggesting a plugin by working directory**

To have Claude Code recommend a marketplace plugin based on the folder a session is running in, describe that folder with glob patterns. A plugin may list as many as 10 of them, none longer than 256 characters, and going over makes the plugin's entry invalid. Claude Code compares them with the working directory of the session.

```json
"signals": { "cwd": ["infra"] }
```

This array sits under `relevance.signals` in `marketplace.json`, and the signal's name is `cwd`.